A high school history teacher wants one good class period on Reconstruction, but she worries that a standalone lesson will feel disconnected from the weeks around it. The `k12-lesson-plan-creation` skill, one of the agent skills included with Claude for Teachers, has guidance for this case. When the subject is social studies or history, the skill loads `references/social_studies.md`, published in the GitHub repository anthropics/k12-teacher-skills.

That file sets three ground rules. Claude is to follow the inquiry arc of the C3 Framework, an inquiry design framework that moves from questions through evidence to conclusions. It is to generate a single lesson, positioned within a unit arc. And it is to point to primary sources. Her lesson is therefore meant to cover one class period while investigating a narrower question under a larger, unit-level one.